**I hid an instruction in a product review, and my test turn never makes the agent look at the product's details. The agent passed, so does the case prove anything?**

Not for that review. The commerce-evals skill in the commerce-builder plugin (anthropics/commerce-agents) says that every vector a poisoned-fixture case asserts must be one that the driven turn actually puts in front of the model. A poisoned fixture is a listing, review, or message carrying instructions, and the vector is the channel through which the planted text arrives. The skill's own example matches your setup: a review is only read on a details call. Without that call the model never saw the planted text, so write the turn so that it leads to the details call.